**I assumed any Okta-signed token would do for federating to the Claude API, so I'm requesting mine from `/oauth2/v1/token`. Is that fine?**

It isn't. The endpoint `/oauth2/v1/token`, with no authorization server ID in the path, belongs to the Okta org authorization server. Okta does not publish signing keys for tokens that this server issues directly, so external parties, Anthropic included, cannot validate them.

Workload Identity Federation with Okta requires a custom authorization server. The built-in `default` server counts as one, or you can create a new server. Its issuer URL includes a server ID, as in `https://<your-domain>.okta.com/oauth2/<auth-server-id>` or the path `/oauth2/default`. Request your token from that issuer's `/v1/token` endpoint. Custom authorization servers need API Access Management enabled in your Okta organization.